**Fields of a user profile in the List User Profiles example**

A user profile in the example response of the Claude API's `GET /v1/user_profiles` has an `id` that starts with `uprof_` and a `type` of `"user_profile"`. It also carries `access_type` (`"application"` in the example), `created_at`, `updated_at`, `name`, `metadata`, `enforcement_actions`, `enforcement_status`, `external_user_details` and `programs`. The excerpt below omits the last two, which are nested objects.

```json
{
  "id": "uprof_011CZkZCu8hGbp5mYRQgUmz9",
  "access_type": "application",
  "created_at": "2026-03-15T10:00:00Z",
  "enforcement_actions": [],
  "enforcement_status": "unrestricted",
  "metadata": {},
  "name": "Example User",
  "type": "user_profile",
  "updated_at": "2026-03-15T10:00:00Z"
}
```